Anything a law student reads as prose from Anthropic's claude-for-legal study-plan skill, whether a summary shown in chat or a `study-plan.md` document saved beside the plan, has to open with one fixed line. The YAML file is exempt since it holds data. The skill describes the line as "the output's identity" and forbids dropping it, rewording it or moving it. Copied word for word from `## Outputs` in the plugin config, the line is `STUDY NOTES — NOT LEGAL ADVICE`.